**Q: Once I hand over templates and signed agreements, what does the commercial-legal cold-start interview do with them?**

The skill, part of the commercial-legal plugin in Anthropic's claude-for-legal repository, gives Claude four steps:

1. Read the templates first and extract starting positions for each playbook category.
2. Read the signed agreements and extract the actual signed terms.
3. Compute the delta, meaning where signed agreements differ from templates or stated positions. In the skill's words, "The delta is the real playbook."
4. Look for patterns by agreement type and counterparty size.

On the last step, the skill notes that teams often have different effective fallbacks for enterprise versus startup counterparties, or for vendor versus customer paper.